**Is there a sample app or official documentation for custom video layouts in Zoom meetings?**

Both exist, and the Zoom plugin's immersive-mode example (under `partner-built/zoom-plugin` in anthropics/knowledge-work-plugins) links to them. Custom layouts that replace the standard gallery view are built with immersive mode in the Zoom Apps SDK Layers API. The sample app it points to is `zoom/zoomapps-customlayout-js` on GitHub, at https://github.com/zoom/zoomapps-customlayout-js. For documentation, it lists the Layers docs at https://developers.zoom.us/docs/zoom-apps/guides/layers-api/. The same resource list also includes the plugin's own Layers API reference file, which it links as `../references/layers-api.md`.